A museum's catalogue-tagging assistant shows curators a status line, and its code assumes that every such line is followed by a tool call. One afternoon the last line says the response was cut off, nothing follows it, and the loop crashes looking for a `tool_use` block.

The status lines are progress updates from Claude Opus 5.5, returned as thinking blocks on the Messages API when `thinking.display` is `"updates"` and the beta `thinking-display-updates-2026-08-18` is sent. Usually an update sits right before the tool call it introduces. A response that is cut off, however, can end with a progress update saying so.

The loop needs a branch for a response whose final block is an update, treating the work as unfinished. Anthropic's Progress updates reference shows how to continue from there. The display setting is in beta.